`AsAny()` is a method on response content blocks in the Anthropic Go SDK, and it returns a value that accepts a type assertion. Asserting to `anthropic.TextBlock` sets `ok` to true for text blocks, and the resulting `textBlock.Text` contains Claude's words. The loop below ranges over `message.Content`, where `message` is the Claude API response returned by `client.Messages.New`.

```go
for _, block := range message.Content {
	if textBlock, ok := block.AsAny().(anthropic.TextBlock); ok {
		fmt.Println(textBlock.Text)
	}
}
```